**`database.url` or `migrate.database.url`?**

*My server values file for self-hosted Claude Managed Agents on Kubernetes has both keys. Which one do I copy for a backup test, and do I paste it unchanged?*

Take `migrate.database.url`. The `database.url` value is the fallback for when `migrate.database.url` isn't set. The string names the database and the role, which fill the `<database>` and `<role>` placeholders in the test commands.

Edit it before use. Remove any password, because the load command prompts for it. If the string contains a certificate path, point it at a copy of the certificate on the machine where you run the command. For the load itself, also change the database name to `<database>_restored`, the second database that receives the backup.